**Reading checklist for the EFS bucket template: what to search for and what should turn up**

Before a customer connects an Amazon S3 bucket to Enterprise Frontier Safeguards (EFS), a reviewer can check the CloudFormation template with a few text searches.

**Search the outputs for `RoleArn`.** Expect seven matches, one per IAM role: `IngestRoleArn`, `ReadRoleArn`, `MaintenanceRoleArn`, `MediaErasureRoleArn`, `VerifyRoleArn`, `TranscriptsRoleArn` and `ReviewRoleArn`.

**Search `TranscriptsRolePolicy` for `s3:GetObject`.** Expect nothing. The transcripts role cannot read what it stores.

**Search `ReviewRolePolicy` for `s3:GetObject`.** Expect one statement, whose resources leave transcripts out:

```yaml
- Sid: ReviewReadsCasesAndResponses
  Effect: Allow
  Action: s3:GetObject
  Resource:
    - Fn::Sub: "${RetentionBucket.Arn}/review-cases/*"
    - Fn::Sub: "${RetentionBucket.Arn}/review-responses/*"
  Condition:
    StringNotEquals:
      aws:SourceIdentity: anthropic-efs-review-removal
```

**Search the same policy for `review-responses`.** Expect that read statement and a list statement, with no put or delete. The customer's responses are read-only to the review role. Both statements exclude `anthropic-efs-review-removal`, so sessions with that source identity (the label for a session's job) cannot get or list responses.

**Search both policies for `s3:PutObject`.** Every match should require `s3:x-amz-server-side-encryption` to be `aws:kms` and `s3:x-amz-server-side-encryption-aws-kms-key-id` to be the full ARN of `RetentionKey`, the stack's KMS key. This covers transcripts, setup probes, review cases, summaries and notices.

**Search `VerifyRole` for bucket-setting reads.** This role serves "Test setup" and later checks. Expect actions such as `s3:GetBucketPolicy`, `s3:GetBucketTagging`, `s3:GetBucketVersioning`, `s3:GetBucketPublicAccessBlock`, `s3:GetEncryptionConfiguration`, `s3:GetLifecycleConfiguration` and `s3:GetIntelligentTieringConfiguration`. Expect also an `s3:ListBucket` grant for `inventory/*` and `safeguards-data/inventory/*`.